**Three apps, three ways to recover from a refusal**

One app routes by its own business rules, so the replacement model depends on its logic; it retries the refused request on another model itself. A second wants the Claude SDK to retry, or runs on a model or platform that API-side retries don't cover; it uses client-side fallback. A third makes raw HTTP calls, has no SDK for its language, or simply wants one request to produce an answer. That app uses server-side fallback, the beta feature of the Claude Messages API.